Most tools in a desktop driver for the Anthropic Python SDK's beta computer toolset (`computer_toolset_20260801`) need no result object. A method such as `type`, `scroll` or `left_click` may return nothing at all, or a single line of text that the model reads. Three tools differ. The one that reports the pointer, `cursor_position`, hands back a `BetaComputerCursorPositionResult`, and the two that capture an image, `screenshot` and `zoom`, each hand back a `BetaScreenshotResult`.